**Only one of our deployments is meant to call Claude, so a cluster-wide wildcard in the federation rule is harmless, isn't it? We used `system:serviceaccount:*`.**

It isn't harmless. A Workload Identity Federation (WIF) rule compares `subject_prefix` with the `sub` claim of the Kubernetes token, and `system:serviceaccount:*` fits every service account in the cluster. Any pod there can obtain a federated Anthropic token, whatever you intended.

Replace it with the full `system:serviceaccount:<namespace>:<name>` value and drop the trailing `*`. That fixes both the namespace and the service-account name. For a service account `ranker` in the namespace `search`:

```json
"match": {
  "subject_prefix": "system:serviceaccount:search:ranker",
  "audience": "https://api.anthropic.com"
}
```

Keep `audience` in the block as well, with the same value on the pod's `serviceAccountToken` projection.